# Decision guide: stripping `Authorization` on the self-hosted Agent Proxy

The self-hosted Agent Proxy for Claude Code lets you strip headers from sessions' requests. These questions show what stripping `Authorization` changes.

**Is the goal to keep the header's value out of checks?** No stripping is needed for that. In the checks that describe each request to Anthropic, the session's `Authorization` header appears by name only. Other headers differ: by default, their values go into the check, cookies and API keys included, along with the whole query string. A header you strip appears by name only.

**Do programs in your sessions sign in with credentials they can read?** A program can send a `.netrc` entry or a command-line tool's token to an allowed HTTPS host. The proxy forwards it when no saved credential is added for that host, and only to the request's own host. Stripping ends this forwarding on every request the proxy decrypts.

**Is the header already removed for your hosts?** Without stripping, the proxy removes it:

- On plain HTTP
- For `anthropic.com`, `claude.ai`, `claude.com`, and their subdomains except `api.anthropic.com`
- For github.com, its subdomains, and GitHub's user content and container registry hosts
- By default, wherever the proxy adds a saved credential

**Do you rely on saved credentials?** They keep working. A saved credential that sets `Authorization` is still added after stripping.

**Can your runners register directly?** Stripping `Authorization` requires it. Sessions on such runners hold tokens that also work without the proxy. For those sessions, the proxy checks each Anthropic API connection and can pass it through without decrypting it.

Strip `Authorization` when sessions should not send their own sign-ins and direct registration is workable. Leave it in place when tools depend on their own tokens.